The access screen of a charity's volunteer-coordination tool has one checkbox per person, labeled "admin". Once the tool started importing people from the charity's Claude Enterprise (claude.ai) organization, the checkbox could not describe what came back.

Each member of a Claude Enterprise organization holds exactly one organization role, and Admin API reads report it in the `role` field as one of five values:

- `user` is a standard member.
- `managed` is a member whose permissions come through the custom roles attached to their groups.
- `owner` is an organization owner.
- `membership_admin` is a member who can manage the organization's members.
- `primary_owner` is the organization's primary owner, and exactly one exists.

The developer should replace the checkbox with a single field that accepts these five strings. A list per person is not needed, since nobody has two organization roles.